**Questions a new administrator asks about EFS customer-owned storage on Amazon S3**

*Where does the data go?*
Into a bucket in your own cloud account. Customer-owned storage is part of Enterprise Frontier Safeguards (EFS), and it keeps a workspace's Sealed Safety Data in that bucket.

*Is the feature generally available?*
No, EFS is in beta. Your organization uses it under its agreement with Anthropic, such as the Internal use only terms, the Commercial Terms of Service, and the Service Specific Terms.

*How can I tell whether my organization has access to EFS?*
Open the Programs page in the Claude Console at https://platform.claude.com/settings/programs. If your organization has access, Enterprise Frontier Safeguards appears there with a **Configure** button.

*Who does the work in the Claude Console?*
An Organization Admin does. That person gets the setup file and connects the bucket.

*Where does the setup file come from?*
It comes from the **Connect storage** dialog in the Claude Console. The same dialog runs the test of your setup.

*What happens in my cloud account, and what happens in the Claude Console?*
The resources are created in your cloud account first and connected in the Claude Console afterward. On the cloud side, you update your cloud organization's policies so that select external accounts are allowed access, you create the bucket with its encryption key, and you create the roles through which Anthropic gets access to the bucket. The fourth step belongs to the Claude Console, where you connect the bucket and test the setup.

*When can a workspace start using the bucket?*
After the test passes.